**Coming from firewall rules, I assumed `*.example.com` covers the root domain too. Same deal in Managed Agents?**

It doesn't. In a Claude Managed Agents (beta) cloud environment with `limited` networking, the wildcard `*.example.com` in `allowed_hosts` matches every subdomain of `example.com` and leaves out `example.com` itself. The reverse also holds: a bare hostname matches that exact host only, so an entry of `example.com` won't let the sandbox reach `www.example.com`. When your agent needs both the root domain and its subdomains, list both forms, as this Python example does:

```python
environment = client.beta.environments.create(
    name="site-access",
    config={
        "type": "cloud",
        "networking": {
            "type": "limited",
            "allowed_hosts": ["example.com", "*.example.com"],
        },
    },
)
```